# Annotated Python: pruning invalid thinking from a stored history

A job on `claude-haiku-5-5` continues saved conversations with thinking type `"disabled"`, and the Claude API answers with the 400 error "The block is bound to a different conversation": content before a stored thinking block has changed. Sending `thinking.block_binding.prefix_mismatch_behavior: "drop_block"` is a poor fit, because it needs type `"adaptive"`, which would turn thinking on and add output tokens. The same holds for `"between_tools"`, the other thinking-off type. In these cases, and wherever the setting can't be sent, the history is pruned by hand.

```python
THINKING = {"thinking", "redacted_thinking"}

def prune(messages, msg_pos, block_pos):
    remove_all = any(m["role"] == "system" for m in messages) or any(
        a["role"] == b["role"] for a, b in zip(messages, messages[1:])
    )
    for i, m in enumerate(messages):
        if isinstance(m["content"], list):
            m["content"] = [
                blk for j, blk in enumerate(m["content"])
                if blk["type"] not in THINKING
                or (not remove_all and (i, j) < (msg_pos, block_pos))
            ]
    return messages
```

For an error beginning `messages.1.content.0`, call `prune(messages, 1, 0)`.

**Why later blocks go too.** Removing the named block alone makes the error name the next invalid one, so the function drops it and every `thinking` and `redacted_thinking` block after it.

**Why `remove_all` exists.** The error folds a `role: "system"` message, or a second consecutive message of one role, into the preceding message. Its position can then be lower than the array index, so such histories lose all their thinking blocks. An `input_transformations` entry differs: its `path` counts each message on its own.

**After the call.** All other blocks are untouched. Save the pruned history, resend the request, and don't put the removed blocks back.